**Programmatic tool calls and how limits count them**

A programmatic tool call is one that Claude's code makes from inside the code execution container, using tool version `code_execution_20260120` or later. The Claude API subjects these calls to the same rate limits as regular tool calls. Counting is individual: every tool call made from code execution counts toward the limits on its own, so grouping several calls into a single execution does not lower their rate-limit cost.